`initial_events` lets a Claude Managed Agents client put a session's opening events in the create call, where they are processed in list order. The array is optional and replaces the separate first send. A non-empty list creates the session directly in `running`. Only `user.message` and `user.define_outcome` are accepted, up to 50 events.

```python
# Python SDK
session = client.beta.sessions.create(
    agent=AGENT_ID,
    environment_id=ENVIRONMENT_ID,
    initial_events=[
        {"type": "user.message", "content": [{"type": "text", "text": "Review the auth module."}]},
    ],
)
```